Before summary indexing with re-ranking can be measured, the Claude Cookbook's July 2024 guide to retrieval augmented generation needs a searchable database of summary-indexed documents. Two lines of Python prepare it. One constructs a `SummaryIndexedVectorDB` named `anthropic_docs_v3`, and the other points it at `data/anthropic_summary_indexed_docs.json`:

```python
# Initialize the SummaryIndexedVectorDB
level_three_db = SummaryIndexedVectorDB("anthropic_docs_v3")
level_three_db.load_data("data/anthropic_summary_indexed_docs.json")
```

The resulting variable, which the Level 3 retrieval evaluation searches, is called `level_three_db`.